A desktop engineer is about to push an update of Claude Desktop on a third-party platform (3P) to 400 staff. A tester on a fresh laptop saw a question about her line of work before the home screen appeared, and the engineer worries that everyone will see it.

They won't. Claude Desktop 20.3155.0 or later asks a new user what kind of work they do before showing the home screen. A user counts as new when the app's data folder for their account on that device holds nothing from earlier use, so updating the app doesn't trigger the question.

The app also skips the question on a Windows virtual desktop, provided it recognizes the desktop as one that resets when users sign out. While product analytics are on, they can include the user's answer.